A music licensing service grants usage rights once a rights manager says yes. Its backend watches the agent's session, and when the result of the custom "ask the rights manager" tool reads "approved", it issues the license. The developer reasons that only his own client ever sends that result.

With async tools in Claude Managed Agents (beta, header `managed-agents-2026-04-01`), where the agent calls tools from scripts, that assumption is unsafe: a script can send a custom tool's result itself. In any environment, it needs a call that can use a credential that the API accepts for `user.custom_tool_result`. In a self-hosted sandbox, any code that can use the worker's credential can do the same.

The result is therefore no proof of approval. The licensing code should check a record filled from the rights manager directly before it grants anything.